Adding an MCP server to Claude Code puts two kinds of information on one command line. One kind is meant for Claude Code itself, namely the scope and the name that labels the server's tools. The other kind is the start command that launches the server. The two are kept apart by a standalone `--` in `claude mcp add`, with Claude Code's settings on the left and the start command on the right. Here it follows the name `rooms`:

```bash
claude mcp add --scope user rooms -- uvx --from "mcp[cli]==2.4.0" mcp run /path/to/server.py
```